"Write-only" describes an argument that Terraform passes along to the API and then doesn't keep: the value is absent from state and from plans. The Anthropic Terraform provider (beta) applies this treatment to the secret arguments of the `anthropic_beta_vault_credential` resource, for example `token_wo` and `secret_value_wo`. One consequence is that Terraform can't tell when such a value changes, so each of these arguments has a companion `_wo_version` argument that you change to send a new value.